**Question:** Two quick ones on Claude's adaptive thinking. Is it still beta on Google Cloud? And is it ZDR eligible?

**Answer:** It isn't beta there. Adaptive thinking, where Claude determines per request whether to think and for how long, is stable on Claude Models on Google Cloud, both Anthropic managed and Google managed. It has the same stable status on the Claude API, Claude Platform on AWS, Amazon Bedrock, Amazon Bedrock (bedrock-runtime) and Microsoft Foundry.

As for ZDR, short for zero data retention, the feature is eligible. That eligibility carries one condition: restrictions apply to Covered Models.